**I wrote a watchdog that restarts a Claude Code self-hosted runner the moment `/healthz` shows `"connected": false`. Good idea?**

Loosen it. On a runner in a Claude Code self-hosted environment (public beta on Team and Enterprise plans), a single failed poll is enough to flip `connected` to `false`, and the next poll that succeeds flips it back to `true`. One `false` reading is not a reason to restart the runner, so your watchdog shouldn't act on it alone.

Read `last_error` in the same response to see why that poll failed. Both `connected` and `last_error` require Claude Code v2.1.347 or later.